**`/login` and the Cloud gateway button for company-account sign-in**

`/login` opens the sign-in screen in a Claude Code terminal session when it doesn't appear by itself. Where an administrator has set up company-account sign-in to an LLM gateway (Claude Code v2.1.347 or later), a developer runs `claude`, uses `/login` if needed, presses Enter, and signs in on the page that opens in the browser. VS Code has its own path: send a message, then click **Cloud gateway** followed by **Sign in** on the sign-in screen. Developers do this on each computer.